**`client.messages.create`: third request of an async test run (Python SDK)**

`client.messages.create` on `claude-opus-5-6` carries the full history in the last of three requests. The tool loop builds that history one request at a time. The late result for `toolu_01` is final and has no `status`.

```python
import anthropic

client = anthropic.Anthropic()

response = client.messages.create(
    model="claude-opus-5-6",
    max_tokens=1024,
    tools=[
        {
            "name": "run_tests",
            "description": "Run the test suite of one package. A run takes minutes.",
            "input_schema": {
                "type": "object",
                "properties": {"package": {"type": "string"}},
                "required": ["package"],
            },
        },
        {"type": "wait_20261101", "name": "wait"},
    ],
    messages=[
        {"role": "user", "content": "Run the tests of the api package and tell me what failed."},
        {"role": "assistant", "content": [
            {"type": "tool_use", "id": "toolu_01", "name": "run_tests", "input": {"package": "api"}},
        ]},
        {"role": "user", "content": [
            {"type": "tool_result", "tool_use_id": "toolu_01",
             "content": "Started job 12. The tests are still running.", "status": "running"},
        ]},
        {"role": "assistant", "content": [
            {"type": "text", "text": "The tests are running."},
            {"type": "tool_use", "id": "toolu_02", "name": "wait", "input": {}},
        ]},
        {"role": "user", "content": [
            {"type": "tool_result", "tool_use_id": "toolu_02", "content": "A result arrived."},
            {"type": "tool_result", "tool_use_id": "toolu_01",
             "content": "227 passed, 1 failed: test_login"},
        ]},
    ],
)
```

The response from `claude-opus-5-6` in this Claude API example reports which test failed.